**I saw `ant apply` in a repo's setup steps for Claude Managed Agents. What does it do, and do I need it if I'm writing Java?**

`ant apply` is an Anthropic CLI command. It takes agent and environment definitions that you keep as version-controlled files and syncs them to Claude Managed Agents. This file-based workflow is the recommended way to provision both kinds of resource, and that holds for Java projects too.

Your Java code doesn't disappear. It stores the agent ID and starts sessions with `client.beta().sessions().create`. The SDK's beta methods `client.beta().agents().create` and `client.beta().environments().create` remain available for cases where you must provision programmatically, and in production such a create call belongs in setup code, outside the request path.